# Decision guide: which Claude for Android features need a permission?

Claude for Android works with other apps through Android's standard sharing and intent systems, the secure methods common to every Android app. Some actions go through with no permission at all, while others need approval first.

| What you want | Permission needed? |
|---|---|
| Draft a text or an email | No. It uses Android's sharing system. |
| Write or draft a calendar event using just the system UI | No. |
| Read the calendar and view events | Yes. |
| Use Location and Maps | Yes, when Claude needs to access your location. |
| Read data from Health Connect, Android's centralized health and fitness platform | Yes. Claude requests specific health data categories when needed. |

**If you want help with messages,** there is nothing to grant. Claude only creates new content and does not read your existing messages or emails.

**If you want Claude to check your schedule,** grant calendar access. "What meetings do I have tomorrow?" requires reading events. Editing an event also depends on your ownership of it.

**If you want nearby suggestions,** approve location access. Members of Team or Enterprise plans can't access the location tool at this time.

**If you want fitness analysis,** check eligibility first: health features are in beta on Pro, Max, and Ultra plans only, require Android 14 or later, and are limited to the US.

App permissions can be revised at any time under Settings > Apps > Claude > Permissions. Open an item listed under **Allowed** or **Not allowed**, then pick "Allow only while using the app" or "Ask every time", or remove the permission with "Don't allow". Health Connect permissions are managed separately.